Every Monday morning, a marketing operations manager pulls campaign numbers from several tools and posts a recap for her team in their chat workspace. She would like an automated helper to do it on time each week, or whenever a campaign closes, and to be reachable where her team already talks.

Runlayer Agents, part of the Runlayer AI security and enablement platform powered by Claude, covers each piece. An agent built there can be given connectors, skills and subagents, so it has the access and helpers the recap needs. It can run on a schedule, which suits the Monday recap, or on an event trigger, which suits the campaign-close case. Runlayer also lets her turn the agent on in Slack with one click, putting it in the workspace her team uses.